The `mcp_server_name_invalid` error code arrives in a 400 response when a Model Context Protocol (MCP) server name is empty, is too long, or contains an unsupported character. The Claude Messages API runs this check on Claude Opus 5.6 and Claude Sonnet 5.6 for requests that use the beta MCP connector. It covers the names in `mcp_tool_use` blocks sent back to the API as well, which are the blocks recording Claude's MCP tool calls in a `server_name` field. The error message states the limits.